**Q: Coming from other REST APIs, I'd expect a PATCH or PUT to modify an environment. What does the Anthropic TypeScript SDK send for the basic environment operations, and what comes back?**

The update is a POST to the environment's own path. These are the basic methods in the beta namespace `client.beta.environments`:

```ts
client.beta.environments.create({ ...params })
client.beta.environments.retrieve(environmentID, { ...params })
client.beta.environments.update(environmentID, { ...params })
client.beta.environments.list({ ...params })
```

Creating sends POST /v1/environments, retrieving sends GET /v1/environments/{environment_id}, and updating sends POST /v1/environments/{environment_id}. Each of those three returns a `BetaEnvironment`. Listing sends GET /v1/environments and returns a `BetaEnvironmentsPageCursor`. The environment's ID is the first argument for `retrieve` and `update`, while `create` and `list` take only the params object.